Who sends the stop signal is a decision to make when an orchestrator launches per-session containers for self-hosted Claude Managed Agents work. The work poller can post it once its iterator exits, or the launched container can own it. If the container owns it, the poller's automatic signal should be switched off. In the Python SDK that means passing `auto_stop=False` to `client.beta.environments.work.poller()`; the Go equivalent in `WorkPollerOptions` is `AutoStop: param.NewOpt(false)`.